An airline's analytics engineer wants the Claude Enterprise cloud sessions of one project, sorted by latest activity. Each half of the query works alone, but the combined request fails with a 400.

The Compliance API's `GET /v1/compliance/apps/sessions/remote` enforces two rules about activity ordering:

- With `order_by=updated_at`, `organization_ids[]` is the only other filter allowed. That excludes `project_ids[]`, `user_ids[]` and `created_at` ranges.
- The `updated_at.*` filters, such as `updated_at.gte`, work only together with `order_by=updated_at`.

Breaking either rule returns a 400. Polled entries have the same fields as in the default order, so the engineer can poll the organization and match `claude_project_id` in her own code. The unfiltered list can omit some project sessions that `project_ids[]` would return.

Requests with `order_by=updated_at` also have a rate limit of their own, so the poller should handle 429 Too Many Requests.